Mateo maintains the container image for a research group's Python tools. The build installs the plain `anthropic` package, and a colleague has just asked to call Claude using the group's Google Cloud identity. He needs to know whether the image has everything required.

One piece is missing. The colleague's code will use `AnthropicGoogleCloud`, the Anthropic Python SDK client that serves the Anthropic API through Google Cloud and authenticates with Google Cloud IAM credentials. Google auth support is an optional dependency of the SDK, requested through the `google_cloud` extra. Mateo changes the install step to:

```bash
pip install "anthropic[google_cloud]"
```

With the extra installed, the client can use Application Default Credentials, the Google credentials discovered through `google.auth.default()`, or an explicit `google.auth` Credentials object. The import in the colleague's code is `from anthropic import AnthropicGoogleCloud`.